Four areas frame the structural comparison between the skill that won a blind comparison and the skill that lost:

- clarity and specificity of instructions
- script and tool usage patterns
- example coverage
- edge case handling

The material for this comparison is each skill's `SKILL.md` plus its key referenced files. Reading them and finding the differences is step 2, "Read Both Skills", for the Post-hoc Analyzer agent in the skill-creator plugin.